# Reconnecting an MCP server that stopped during a Claude Code session

After an unexpected stop, an MCP (Model Context Protocol) server can be blocked in your Claude Code session. This belongs with the problems of stdio servers exiting or not starting. To bring the server back, reconnect it by way of the following command:

```text
/mcp
```

The status that calls for this step reads `blocked by an unexpected stop earlier in this session (reconnect via /mcp)`.